Plain text that an agent writes in its turn never reaches its peers in the Claude Cookbook's async multi-agent orchestration recipe. Reaching another agent takes a tool call that names at least one recipient in the string array `recipient_ids` and supplies the message as the string `content`, and both fields are required. An input addressed to two teammates looks like this in Python:

```python
{"recipient_ids": ["lead", "helper2"], "content": "Hi all, I'm Ada."}
```

Each recipient then finds the text attached to the end of its next tool result. The tool that does this, and the only route between agents, is `send_message`.